New C/C++ code should need a justification, while C/C++ code that already exists can stay without a rewrite, even though rewrites assisted by AI are becoming more viable. Anthropic draws this line because memory-safety bugs account for a large share of severe vulnerabilities, and Rust, Go, and managed runtimes are free of them. Teams planning a move can consult roadmaps published by CISA, the NSA, and the NCSC, which Anthropic calls useful. The recommendation, "Prefer memory-safe languages for new code," comes from Anthropic's "Preparing your security program for AI-accelerated offense."